Installing packages on a firewalled machine connected to Claude Science (beta) takes more than the four Anthropic and Claude hosts used for the connection (`api.anthropic.com`, `platform.claude.com`, `claude.ai`, `downloads.claude.ai`). Six more entries have to be allowed: `github.com`, `*.githubusercontent.com`, `cran.r-project.org`, `conda.anaconda.org`, `pypi.org`, and `files.pythonhosted.org`. When the firewall can't be opened to them, an SSH connection is the alternative.